Rosa has installed and configured a memory plugin for Claude to organize her startup's engineering notes, but she is looking at an empty chat box and does not know how to phrase a first request.

The GoodMem plugin's marketplace listing suggests four prompts to try:

- "Create an embedder using OpenAI text-embedding-3-small" sets up an embedder, the model that turns text into vectors.
- "Create a memory space called 'project-docs' and ingest this file" makes a space and stores a document in it.
- "Search my memories for authentication error handling" runs a semantic search.
- "Write a Python RAG pipeline using the GoodMem SDK" asks Claude for a script.

The first three are direct operations, for which Claude invokes GoodMem's MCP tools. The fourth uses the plugin's other mode, in which Claude generates Python code with the GoodMem SDK.